`org:admin` is the token scope that grants management access to an entire Claude Console organization, and there are two ways to obtain a token carrying it. A person working at a terminal signs in through the `ant` CLI, the Claude Platform command-line tool, and must hold the admin role to request this scope. An automated job gets the token through Workload Identity Federation (WIF), provided the job's platform has an identity provider. For that route, an admin creates a federation rule that grants `org:admin`.